**Q: My handler rejects any left click from the Claude API beta computer toolset that lacks a position, since I figured `coordinate` is mandatory. Is it?**

It isn't, so the handler would be turning away valid calls. `BetaComputerLeftClickInput`, the input of the `left_click` action in the Claude API beta Messages reference, clicks the left mouse button at the specified (x, y) pixel coordinate, or at the current cursor position if `coordinate` is omitted. A missing `coordinate` thus has a defined meaning, which is to click where the cursor currently sits. The same toolset's `double_click` action follows an identical rule for an omitted `coordinate`.